# Choosing between `autoConnect` and `enterpriseManaged`

Claude Desktop on 3P has two boolean settings that spare people from pressing Connect on a managed MCP server. Both belong to the `oauth` object of a remote (`http` or `sse`) `managedMcpServers` entry in Bring your own client mode (`oauth.mode` `byo`). Both fall back to a Connect press when they cannot complete the sign-in.

| | `oauth.autoConnect` | `oauth.enterpriseManaged` |
| - | - | - |
| What happens | The app signs each person in, provided the identity provider can do it without a prompt. | Your identity provider confirms each person to the server. |
| Entry must have | `clientId`, `scope`, and `tenantId`, one `authorizationServer`, or `authorizationUrl` with `tokenUrl` | `clientId`, one `authorizationServer` and an API `scope`, all from the connector's service |

**Pick `autoConnect`** when your identity provider can complete the sign-in silently. Include `openid` in `scope`, except when `authFlow` is `broker`. The app does not load an entry that lacks the required settings. Windows adds a condition: Entra ID needs `authFlow` set to `broker`, and any other provider has to accept the Windows sign-in. The signed-in account must match the person's user name or email address in Claude, and `main.log` explains failures.

**Pick `enterpriseManaged`** when your identity provider can vouch for people to the connector's service. This option depends on how people sign in to the app itself. That sign-in must be either `inferenceIdpOidc` with `bearerTokenType` set to `access_token`, or `bootstrapOidc` with a `clientId` whose ID tokens your gateway never receives. Its `scopes` need `openid`, `profile`, `email` and `offline_access`. At the identity provider, allow that client to connect to the service. In Okta, this means making it an AI agent with `Client ID only`.